An event-planning firm assembles two things by hand for every conference client: a cost workbook whose tabs feed one another, and a presentation that summarizes the plan. The developer automating this doubts that a model can manage formulas spanning several tabs, and the first trial deck ignored the firm's look.

Claude Opus 5 generates and works with complex, multisheet spreadsheets with non-trivial formulas, and it produces well-structured slide decks, so both deliverables are within its range.

The firm's look has to come from the prompt. Claude Opus 5 should be prompted with any specific styles or templates that it needs to follow. For this product, that means stating the slide order, the heading style and the tab layout that clients expect, alongside the request for the workbook and the deck.